Fatima is an Owner of her company's Claude organization. During a pilot she limited Claude's pull request help to a handful of named engineers. Now a developer reports that their code-formatting bot's pull requests on github.com get no help, even though the repository lists the bot.

For PR Steward, a Claude Code feature, listing a bot in the `steward:` block of `.claude/skills/steward/SKILL.md` isn't enough when an author setting leaves the bot out. Fatima checks two settings:

- If **Runs for** is **Listed users only** and the listed users don't include the bot's login, she adds the login.
- If **Excluded users** includes the bot's login, she removes it from that list.

Other people ask an Owner to make these changes. After either change, someone comments `@claude steward` on the bot's pull request.